**One `tools` entry per prebuilt tool?**

*I started listing bash, file editing and web search as separate items in `tools` for my Claude Managed Agents agent. Is that the right structure?*

You don't need separate items. In Claude Managed Agents (beta), a single entry whose type is `agent_toolset_20260401` enables the prebuilt tools together: bash, file operations, web search, and more. Individual tools are adjusted inside that entry through its `configs` list, where each object names a tool and sets an `enabled` flag.

In the Python SDK, this value for the `tools` argument of `client.beta.agents.create` provides the toolset with web fetch switched off:

```python
tools=[
    {
        "type": "agent_toolset_20260401",
        "configs": [
            {"name": "web_fetch", "enabled": False},
        ],
    },
]
```

To disable another tool, such as `web_search`, add a second object of the same shape to `configs`.